# Design note: where you start a Claude Code background session shapes the failure you see

A Claude Code background session can be started from a terminal, from a script, or by a fork made on claude.ai. The starting point affects whether Claude Code can ask you a question and where a failure shows up.

**A terminal in the session's own directory.** When the directory isn't trusted yet, Claude Code displays the workspace trust dialog, the prompt through which you trust a directory. Accepting it starts the session.

**A script, or a restart from another directory.** No dialog can be shown here, so for an untrusted directory Claude Code declines to start the session and prints the remedy:

```text
Workspace not trusted. Run `claude` in /path/to/project once and accept the trust prompt, then retry.
```

Run `claude` in the named directory, accept the dialog, and repeat the original command.

**A directory that isn't there.** One variant of that error reads `<path> could not be resolved on disk`, meaning Claude Code couldn't locate the session's directory. The remedy is to recreate the directory or to start a new session from one that exists.

**A fork from claude.ai.** Forking a Remote Control session from claude.ai relies on a background session on your machine to run the fork. If Claude Code can't finish starting it, the notice goes into the forked session's transcript:

```text
This forked session could not be started. Fork the conversation again to retry.
```

The session you forked from continues to run. Go back to it, wait until it is idle, and fork it again.